**Stepping away from a long refactor**

Priya, a backend developer, asks Claude Code to rename a module across a large repository. She spends twenty minutes watching the terminal because she worries that Claude will stop to ask for permission while she reads email.

Claude Code's notification event removes the need to watch. Claude Code fires this event when Claude finishes a task or pauses for a permission prompt, provided the user appears to be away from the terminal. Once the event surfaces as a terminal bell or a desktop notification, Priya can switch to other work and come back when she is needed.

What she gets by default depends on her terminal. Ghostty, Kitty, and iTerm2 receive a desktop notification when Claude Code detects them, though iTerm2 needs its alert settings turned on first. For a bell character in any terminal, she sets `preferredNotifChannel` to `"terminal_bell"` in `~/.claude/settings.json`.